# How to Build the Token Endpoint for Zoom Co-Browsing

The customer support co-browsing guide in the Zoom plugin (repository anthropics/knowledge-work-plugins) starts its implementation with an authentication server. In the guide's architecture, the customer browser and the support agent sync with each other, and a third part, your own auth server, generates JWTs (signed JSON Web Tokens), logs sessions and tracks agents.

1. **Define the route.** Create an Express handler for `POST /cobrowse-token` and read `role`, `userId`, `userName` and `caseId` from the request body.
2. **Set the lifetime.** Compute `iat` in seconds and add `60 * 60 * 2` for `exp`; the example token expires after 2 hours.
3. **Build the payload.** It holds `app_key`, taken from `process.env.ZOOM_SDK_KEY`, along with `role_type`, `user_id`, `user_name`, `iat` and `exp`. A `role_type` of 1 means customer and 2 means agent.
4. **Sign it.** Call `KJUR.jws.JWS.sign` from the `jsrsasign` library with HS256 and the secret `process.env.ZOOM_SDK_SECRET`.
5. **Log and respond.** Record the session with `logCobrowseSession(caseId, userId, role)`, then return `{ token }` as JSON.

```javascript
const express = require('express');
const { KJUR } = require('jsrsasign');

app.post('/cobrowse-token', (req, res) => {
  const { role, userId, userName, caseId } = req.body;

  const iat = Math.floor(Date.now() / 1000);
  const exp = iat + 60 * 60 * 2; // 2 hours

  const payload = {
    app_key: process.env.ZOOM_SDK_KEY,
    role_type: role,  // 1 = customer, 2 = agent
    user_id: userId,
    user_name: userName,
    iat,
    exp
  };

  const token = KJUR.jws.JWS.sign('HS256',
    JSON.stringify({ alg: 'HS256', typ: 'JWT' }),
    JSON.stringify(payload),
    process.env.ZOOM_SDK_SECRET
  );

  logCobrowseSession(caseId, userId, role);

  res.json({ token });
});
```

The `caseId` value goes to the logging call and is not one of the payload fields.